To investigate slow seasonal problems, a team behind a hotel-booking assistant wants to keep six months of agent logs and timing data. One developer has started hunting through the agent server's settings for a log rotation or expiry option.

In self-hosted Claude Managed Agents, where the team operates the server itself, that decision is made outside the server. The server keeps no log files and stores no traces or metrics. It writes its log to standard error and, once they are turned on, sends traces and metrics where the OpenTelemetry environment variables point.

How long each is kept depends on the systems that receive it: the log pipeline, the collector, and the tracing backend. The developer should configure the six-month period in those systems, since the server holds no stored copy to fall back on.